**Q: Legal Data Hunter has already finished the world's first legal database spanning all jurisdictions, right?**

Not according to its own wording. In its Claude marketplace listing, Legal Data Hunter says it "is trying to build the world's first omni-jurisdictional legal database." Omni-jurisdictional means reaching across all jurisdictions, and the phrase "trying to build" makes this a goal the company is working toward rather than something it reports as complete. The "world's first" label is likewise part of Legal Data Hunter's stated ambition. What the listing describes as available to Claude is access to 23M+ documents from 160+ jurisdictions through a single MCP server.